Security posture activities sometimes become queryable in the Compliance API Activity Feed after their timestamp has passed, so an integration feeding a security information and event management (SIEM) system has to revisit recent history. It can poll at whatever pace its alerts call for, with every 5 minutes as one example. Successive polls cover much of the same period, which makes dropping any already stored `id` mandatory. The period that each poll covers is a fixed look-back window of 4 hours.